Ravi produces a community theater's online premiere. His Windows control app brings an outside feed from the stage into the session, and he wants to know whether each step with that feed succeeded and how the live broadcast is doing.

`IZoomVideoSDKDelegate`, the C++ event interface of the Zoom Video SDK for Windows, has `onLiveStreamStatusChanged` for live streams and five callbacks for incoming live streams. The Windows API reference in the Zoom plugin of Anthropic's knowledge-work-plugins repository gives the bind, unbind, start and stop responses one shape: a `bSuccess` flag and a stream key ID string. The fifth, `onIncomingLiveStreamStatusResponse`, passes `bSuccess` and a list of `IncomingLiveStreamStatus` entries in place of a key ID.

```cpp
virtual void onLiveStreamStatusChanged(IZoomVideoSDKLiveStreamHelper* pLiveStreamHelper,
                                      ZoomVideoSDKLiveStreamStatus status) = 0;
virtual void onBindIncomingLiveStreamResponse(bool bSuccess, const zchar_t* strStreamKeyID) = 0;
virtual void onUnbindIncomingLiveStreamResponse(bool bSuccess, const zchar_t* strStreamKeyID) = 0;
virtual void onStartIncomingLiveStreamResponse(bool bSuccess, const zchar_t* strStreamKeyID) = 0;
virtual void onStopIncomingLiveStreamResponse(bool bSuccess, const zchar_t* strStreamKeyID) = 0;
virtual void onIncomingLiveStreamStatusResponse(bool bSuccess,
                                                IVideoSDKVector<IncomingLiveStreamStatus>* list) = 0;
```